An accessibility-audit service crawls customer websites with an agent on Claude Managed Agents. Its developer saw a colleague's Messages API app show a short note before every tool call, and is now hunting through the agent's configuration for the same switch.

No such switch exists there. The colleague's app uses the display setting for progress updates, the notes that Claude writes between tool calls on what it found and what it does next. That setting is `thinking.display`, and a Managed Agents agent has no `thinking` field, so it has no display setting.

The setting is available only on the Messages API, where it is in beta: a request to a supported model such as `claude-opus-5-6` sets `thinking.display` to `"updates"` and sends the `thinking-display-updates-2026-08-18` beta. For the audit service on Managed Agents, the way to follow an agent's progress is session events.